A head of business intelligence watches her analysts switch tools each time they need performance numbers. She asks whether any company has solved this with Claude and got the solution to everyone in time for launch.

Anthropic describes one such case in its May 2026 article "How Claude Code works in large codebases." A large retail organization that Anthropic works with built a skill, a package of instructions for a specific task type, connecting Claude to its internal analytics platform. The aim was that business analysts could pull performance data without leaving their workflow. The retailer distributed the skill as a plugin, Claude Code's single installable package for skills, hooks and MCP configurations, and did so before the broad rollout to the business. Anthropic offers the case as an example of plugins distributing what works.